# Comparison: `fhir` and `fhir-developer` in Claude for Healthcare

Two skills in Anthropic's experimental Claude for Healthcare plugin have FHIR in their names, and they do different jobs. FHIR is a standard for exchanging health data through an API, R4 is the version both skills refer to, and SMART on FHIR is the authorization approach used to connect to a FHIR endpoint.

| | `skills/fhir` | `skills/fhir-developer` |
|---|---|---|
| Audience | provider | general |
| Purpose | retrieving a patient's data | FHIR API development |
| Scope | connects to an EHR's FHIR R4 endpoint and pulls the chart and notes | R4 resources, SMART authorization, endpoint patterns |

A provider who wants a patient's chart and notes out of an electronic health record (EHR) system uses `fhir`, which makes the connection with SMART on FHIR. An engineer who is building a FHIR API uses `fhir-developer`, which covers the resources, the authorization and the patterns for endpoints.

The name `fhir` also belongs to a server. The plugin bundles one local MCP (Model Context Protocol) server called `fhir`, which runs on the user's machine and is documented in `servers/fhir/README.md`. That sets it apart from the five hosted servers connected through `.mcp.json`, namely CMS Coverage, ICD-10 Codes, NPI Registry, Clinical Trials and PubMed, which need no setup.

Reading is all the FHIR connector does by default. To use its write tools, a user must explicitly opt in to a scope at login, and the plugin's README says of those tools, "do not point them at a production EHR." The plugin as a whole is intended for evaluation against test or sandbox systems.